"Why are these rows empty?" asks the developer of a home-renovation estimator. She saves the agent's reasoning so that contractors can check how a quote was reached, yet every reasoning row in her database has no text.

Nothing is broken. In Claude Managed Agents, `agent.thinking` is a progress signal: it says that the agent is thinking, and it does not carry the thinking content. The event suits a "working on your estimate" indicator, and it cannot fill a reasoning log.

The words the agent writes arrive in a different event, `agent.message`, which holds the agent's text output. By default it is buffered and emitted only after the model request that produced it finishes. If contractors need a justification for each quote, the practical route is to ask the agent, in a `user.message`, to explain the figures in its reply, and then to store the `agent.message` text.